**Tools execute, yet the console stays empty: dividing the work in a Managed Agents client**

Picture a Python program for Claude Managed Agents in which custom tools run correctly, no agent text is displayed, and paused calls are never answered. The missing piece is the developer's own event loop. Starting the turn with `user.message`, showing what the agent says, and approving or denying paused tool calls, paused `agent.custom_tool_use` events among them, all belong to that loop, which uses the async client. Only the actual running of custom tools, with result delivery and reconnection, is handled by the SDK's session tool runner, `client.beta.sessions.events.tool_runner`, which is meant to operate side by side with such a loop.